**How the three project sync source records differ in shape**

A parser for Claude's Compliance API feed (`GET /v1/compliance/activities`) should not expect the same extra fields on every project sync source activity. The record of a disconnection, `claude_project_sync_source_deleted`, has no descriptor of the resource and no configuration flag. The record of a connection, `claude_project_sync_source_created`, may include `resource_descriptor`. The record of a configuration update, `claude_project_sync_source_updated`, may include both `resource_descriptor` and a boolean called `config_changed`. Where these two fields are defined, they are optional and can be null.